`job-post-builder`, a skill in Anthropic's Small Business plugin, treats its documents in two ways. The job post and the interview guide follow the owner's document format preference, since both are typically pasted or read, not filed. The offer letter stays a real file by default because Phase 6 routes it to DocuSign for e-signature. The plugin's document format file describes this as its override rule, under which an external requirement outranks the preference, and not as an exception to that rule.